**What kinds of requests is the `sentry-cli` skill meant to handle?**

The `sentry-cli` skill, which comes with the Sentry CLI plugin in the Claude marketplace, names its intended uses in its own description. It says to use the skill when the user asks about any of three kinds of things. The first is viewing issues, events, projects or organizations. The second is making API calls, and the third is authenticating with Sentry. A question about how to see a project's issues would fall in the first group, while a question about how to authenticate would fall in the third. In all of these cases the skill acts as a guide for interacting with Sentry from the command line through the Sentry CLI.